Estimating the upgrade effort is the first job for the maintainer of a Java chess-coaching bot. The bot adds plain-text turns to each Claude request and feeds Claude's previous reply back into the conversation. The planned move is from Java SDK v2 to v3, for API version `2026-10-21`.

Although `MessageParam` becomes a union of per-role classes in v3, these calls stay as they are:

- `addUserMessage`, `addAssistantMessage`, and `addSystemMessage` when given a `String`
- `addMessage` when given a `Message` or a `MessageParam`
- `Message.toParam()`

```java
builder.addUserMessage("Was my knight move a mistake?");
```

That line compiles in both versions. The JSON that the SDK sends for messages is also the same, with one exception: a beta system message now has `role` before `content`. Snapshot tests that compare raw request text for such a message need a new expected value.